# How plugin files reach a user's machine in Claude Code

A Claude Code plugin marketplace is a catalog file, `marketplace.json`, that lists plugins users can install. Between the author's repository and the user's machine, files can pass through a git clone and a copy into Claude Code's cache. Each step has rules about what arrives.

**The clone.** Adding a marketplace that lives in a git repository makes Claude Code clone that repository locally, and installing a git-based plugin listed in it clones the plugin's repository. Neither clone fetches Git LFS content. A file tracked by LFS shows up as a pointer file rather than the real data, so anything a plugin depends on has to stay out of Git LFS.

**The copy into the cache.** Symbolic links placed inside a plugin directory let a plugin share files with other parts of its marketplace. While copying the plugin into its cache, Claude Code looks at where each link's target resolves:

| Target resolves | Result in the cache |
| :- | :- |
| Inside the plugin's own directory | Kept as a relative symlink, which still resolves to the copied target at runtime |
| Somewhere else in the same marketplace | Dereferenced: the target's content is copied in place of the link |
| Outside the marketplace | Skipped for security |

**The narrower case.** Two kinds of install follow a tighter rule: plugins installed from a local path, and plugins from a `command` source whose `mode` is `copy`, which is the default. For these, only links that resolve within the plugin's own directory are preserved. Every other link is skipped, and that includes a link to a sibling plugin in the same marketplace.